**Checking the environment for an API key that Claude Code would use**

To see whether the environment holds an API key that Claude Code would prefer over a subscription, open a terminal separate from Claude Code and print the variable's value. A Windows PowerShell user types:

```
echo $env:ANTHROPIC_API_KEY
```

In Windows CMD, percent signs surround the name:

```
echo %ANTHROPIC_API_KEY%
```

On macOS or Linux, a dollar sign precedes it:

```
echo $ANTHROPIC_API_KEY
```

All three forms read the same variable, `ANTHROPIC_API_KEY`.